Halfway through attaching user profile IDs to its Claude API requests, a prompt-playground startup decides to add zero data retention (ZDR) to its premium plan. User profiles let Anthropic tell each end customer's traffic apart, and the engineering lead asks whether offering ZDR adds work and whether it must wait.

It adds a step when ZDR is offered to end customers in promptable offerings on certain models. The startup accepts terms that cover its end customers' traffic. It then checks which end customers are eligible and splits its traffic into workspaces. This step can start before the others are finished, so it can proceed while engineers are still creating profiles, sending IDs on requests and checking that requests carry them. If Anthropic has said that end customers apply to Anthropic for ZDR, the startup doesn't check them itself.